A technical writer on a Windows laptop opened the Claude pane in Word one morning in autumn 2026 and found her earlier conversations gone. The skills she had uploaded to the add-in were missing too. She assumed that she had deleted something by accident or signed in to the wrong account.

Her symptoms matched a known issue with Claude for Word, the add-in for Pro, Max, Team, and Enterprise plans. After the September and October 2026 Microsoft 365 updates on Windows, some users were missing their chat history and uploaded skills in the Claude add-in. The problem was reported for Windows and for some users rather than all of them, and Anthropic was working with Microsoft to solve it.